**Python example for pointing Claude API traces at our OTLP gateway, metadata only, every workspace?**

With admin credentials, the Anthropic Python SDK creates an OpenTelemetry destination, which holds the endpoint URL and the headers that authenticate with it:

```python
import anthropic

client = anthropic.Anthropic()

destination = client.organization.telemetry_destinations.create(
    endpoint_url="https://gateway.example.com/otlp",
    headers={"authorization": "Bearer YOUR_OBSERVABILITY_API_KEY"},
    traces={"content_mode": "metadata_only"},
    workspaces={"type": "all"},
)

print(destination.id)
```

Swap in your own URL and header values, and leave `/v1/traces` off the URL because the API adds it. The returned object carries the new destination's `id`. Once traces are delivered, the observability service that you chose holds them outside Anthropic, and that service's retention and access controls apply.